Before her team's first production launch, Mei has to decide how much memory and processor time to give a new service, and she has little usage data yet.

The example Kubernetes Operations skill, in the enterprise-devops sample from plugin-dev's advanced plugin example (anthropics/claude-plugins-official), says to always set requests and limits for production workloads. Requests are guaranteed resources, and limits are the maximum allowed resources. Its sample reads:

```yaml
resources:
  requests:
    memory: "256Mi"
    cpu: "250m"
  limits:
    memory: "512Mi"
    cpu: "500m"
```

Its tuning advice tells Mei how to proceed. She starts conservatively with low limits, monitors actual consumption, and increases values gradually based on metrics. Requests should match typical usage, and limits should be 2x requests for headroom, which is the ratio in the sample.